**Q: My prompt asks Claude for object positions on a 0 to 1000 scale so results are resolution-independent. Accuracy is disappointing. Is the scale the problem?**

It is a likely cause. Across both image tiers (Claude 4.7 and later models as well as all other Claude models), the guidance is the same: Claude does poorly with normalized coordinates such as 0 to 1000. Change the prompt to request absolute pixel coordinates, for example: "Give the bounding box of the search field in absolute pixel coordinates."

You can still store resolution-independent values by normalizing in your own code. The pixels refer to the image Claude processed, after any resize, so divide by that size. In Python:

```python
x_norm = x / resized_width * 1000
y_norm = y / resized_height * 1000
```